**Q: We use a Claude Console organization, not the Enterprise plan, so I assume "Enterprise applications" in Entra isn't for us. Where's our SCIM app, then?**

It's in Enterprise applications. That label is Microsoft's term for integrated apps and has nothing to do with which Claude plan you have. Microsoft Entra ID has two separate admin areas that matter here. The Claude SCIM provisioning app, which syncs accounts to Claude, lives under Enterprise applications. The SSO/OIDC app, which handles single sign-on, lives under App registrations. IT admins often open the wrong one while chasing an email mismatch between SCIM and SSO, a problem that affects both Enterprise plans and Console organizations using SCIM provisioning.